The Claude tab's workspace in Claude Desktop was changed in v19.28495.1 (2026-12-15) for third-party (3P) deployments on macOS and Linux. Starting from the workspace's next update, it could use less disk space. Macs came with a warning to keep some space free. If the disk fills up, files just written inside the workspace can be damaged, and commands fail until the app is restarted.